A wedding venue's Python site shows couples a live forecast, and the developer wants the model to look the weather up and not guess. Claude Sonnet 5.6 rejects forced tool use, so the request steers the model: strict tools, automatic tool choice, and the tool named in the user message.

```python
client.messages.create(
    model="claude-sonnet-5-6",
    max_tokens=16000,
    output_config={"effort": "medium"},
    tools=[{**tool, "strict": True} for tool in tools],
    tool_choice={"type": "auto"},
    messages=[
        {
            "role": "user",
            "content": "What's the weather in Paris? Use the get_weather tool.",
        }
    ],
)
```

Here `tools` is the list of tool definitions, including `get_weather`. The effort level and the generous `max_tokens` matter because thinking on Claude Sonnet 5.6 counts toward that limit. Without an effort level and room for thinking, the response can stop before it reaches the tool call. With `auto`, the model can also answer without calling the tool, so the site should handle that case.